**`Not enough messages to compact.` in the Claude Agent SDK**

`Not enough messages to compact.` is an example of the result text you get when `/compact`, the command that summarizes older history, runs in a continued Claude Agent SDK session that has messages but nothing it can summarize. This wording appears when the session contains a prompt and Claude has not replied yet. The run is not treated as an error: it finishes with a `success` result. The stream also lacks the `compact_boundary` system message, which is sent only when compaction ran.